**Can a faithful copy of an agent's configuration update that agent?**

No. Suppose a script once ran `ant beta:agents create`, and you now write `agents/summarizer.md` with the same settings. The `ant` CLI's `ant apply` command (1.30.0 or later) creates a duplicate Claude API agent from that file. The same happens for an agent made in the Claude Console. The command finds existing resources through one record only, `claude-lock.json`, and anything absent from it is unmanaged and can't be taken over. For Console agents, **Export as code** supplies a lockfile that already covers them.